The Markdown format is the human-readable output option for MCP tools in the Python MCP Server Implementation Guide, part of the mcp-builder skill in anthropics/skills. The guide sets five rules for it. Use headers, lists and formatting for clarity. Convert timestamps to a human-readable form, such as "2024-01-15 10:30:00 UTC" instead of epoch. Show display names with IDs in parentheses, as in "@john.doe (U123456)". Omit verbose metadata, for example by showing only one profile image URL and not all sizes. Group related information logically.